**One of my projects deserves far more than a card on my portfolio. Can Claude go deeper on just that one?**

It's the work I most want people to see, and the short blurb doesn't show the process behind it.

**Answer:** Ask for that in a follow-up prompt in the conversation where Claude built your portfolio. Claude can expand a single project into a full case study page, which walks through the whole design process. Name the project and list what to include: the problem, the research phase, the design process, iterations, the challenges you faced and how you solved them, and measurable impact. You can also request sections for wireframes, user feedback and lessons learned.